`REVIEW.md` is a file in the GitHub repository anthropics/anthropic-sdk-go, home of the Anthropic SDK for Go. It holds review instructions in two kinds of list: issues to report as "Important", alongside functional bugs, and issues not to report. A generator writes all of the file except the part headed "This repository's own rules". Rules for reviewing the repository's hand-written code go under that heading, and a change anywhere else in the file belongs in the generator.